A developer trying Claude Fable 5.2 for the first time doesn't have to reach for the deepest thinking setting to see what the model can do. Most of its capability gain arrives at the middle of the five effort levels, above `low` and `medium` and below `xhigh` and `max`. That middle level is `high`, which is both the suggested starting point and the value the Claude API applies by default for Claude Fable 5.2.